**Q: What's the right way to verify that my recurring agents on self-hosted Claude Managed Agents are healthy? So far I only glance at the run status.**

Check two separate things.

First, whether runs start. If something that a scheduled deployment uses is archived or missing, such as a vault, the server refuses the run and pauses the schedule. With the server API key, list the runs that have errors, and use each error to work out the fix.

Second, whether the work finished. A run counts as a success as soon as its session starts, even if a model call then fails. The status can't confirm completion, so read the session history to see that the agent finished the job.